**`agent_toolset_20260401` in the Archive Session example**

`agent_toolset_20260401` is the toolset type that appears in the agent's `tools` list in the example response of the Managed Agents Archive Session endpoint (Claude API, beta). The entry has a `configs` array, empty in this example, and a `default_config` that sets `enabled` to `true` and gives a `permission_policy` of type `always_ask`.

```json
"tools": [
  {
    "configs": [],
    "default_config": {
      "enabled": true,
      "permission_policy": { "type": "always_ask" }
    },
    "type": "agent_toolset_20260401"
  }
]
```